Search results (`search_result` blocks, which let Claude cite developer-supplied content) work with these Claude models:

- Fable: `claude-fable-5-2`, `claude-fable-5-1`, `claude-fable-5`
- Mythos: `claude-mythos-5-2`, `claude-mythos-5-1`, `claude-mythos-5`, `claude-mythos-preview`
- Opus: `claude-opus-5-6`, `claude-opus-5-5`, `claude-opus-5`, `claude-opus-4-8`, `claude-opus-4-7`, `claude-opus-4-6`, `claude-opus-4-5-20251101`
- Sonnet: `claude-sonnet-5-6`, `claude-sonnet-5-5`, `claude-sonnet-5`, `claude-sonnet-4-6`
- Haiku: `claude-haiku-5-5`, `claude-haiku-4-5-20251001`

The list totals twenty model IDs across five families on Claude Platform.